Amara builds internal software for a museum. She is writing a Model Context Protocol (MCP) tool and is unsure how to declare its arguments, including one tool that should refuse any argument it doesn't recognize.

The quality checklist in the mcp-builder skill's Node/TypeScript SDK v2 guide, from the anthropics/skills repository, says tool inputs should be Zod object schemas. Zod is the schema library, imported in v2 as `import * as z from "zod/v4"`. The schemas should carry constraints and `.describe()` text for their fields:

```typescript
inputSchema: z.object({ name: z.string().describe("Who to greet") })
```

This object form replaces the v1 raw shape, such as `inputSchema: { q: z.string() }`. For Amara's stricter tool, the checklist names `z.strictObject`, to be used where unknown arguments should be rejected.